An infrastructure engineer's company reaches Claude through a cloud provider, and he is reading the Anthropic Rust SDK to learn how that support is organized and what he has to switch on.

The CLAUDE.md of anthropics/anthropic-sdk-rust explains the arrangement. Each cloud platform is a module under `platforms` with its own `Client`, and that module sits behind a cargo feature, an optional part of a crate that a project enables at build time. The methods that a platform supports are listed by a maintainer in the config of the generator that produces the SDK's generated code.

Two rules matter for his build. Features are additive, so enabling one adds to the crate. The docs also show the feature that each item needs, so he can look up the platform's `Client` there and see which feature to enable.